The finance director of an import business wants one company-wide setting for which countries staff can call, with a few exceptions. The engineer building the tool tried a read permission named like the others and cannot find it in the list.

For account-level Zoom Phone outbound calling, the Zoom plugin's granular OAuth scopes reference in anthropics/knowledge-work-plugins lists these scopes, each ending in `:admin` or `:master`:

- `phone:read:list_outbound_calling_rules` gets the countries and regions or lists the exception rules.
- `phone:write:outbound_calling_rule` adds an exception rule.
- `phone:update:outbound_calling_rule` updates an exception rule or the countries or regions.
- `phone:delete:outbound_calling_rule` deletes an exception rule.

The read scope is the one that differs: its resource is `list_outbound_calling_rules`, plural and prefixed, while the other three use `outbound_calling_rule`. The full string the engineer needs for reading is `phone:read:list_outbound_calling_rules:admin` or `phone:read:list_outbound_calling_rules:master`.